A credit analyst has a thick pile of documents and one narrow question, and past tools have handed her a general summary instead of the answer. In its February 5, 2026 finance article, Anthropic claimed that Claude Opus 4.6 was best in class across three kinds of finance work: research across multiple data sources, financial analysis, and creating deliverables. Her problem falls under research. There Anthropic reported that Claude Opus 4.6 improved on BrowseComp and DeepSearchQA, two benchmarks that test a model's ability to extract specific information from large, unstructured data sources. In practice, Anthropic said, a user can hand Claude a dense set of documents and get back a specific, focused answer instead of a simple summary.